A document sent to the Claude API from C# can be supplied as a base64 PDF, a PDF at a URL, plain text, content blocks or a file. The matching SDK classes are `Base64PdfSource`, `UrlPdfSource`, `PlainTextSource`, `ContentBlockSource` and `FileDocumentSource`. Together they form the `DocumentBlockParamSource` union, and the selected one is assigned to `Source` on a `DocumentBlockParam`.

```csharp
var document = new DocumentBlockParam {
    Source = new Base64PdfSource { Data = base64String },
};
```